**Adding memory can force a change of worker**

A self-hosted agent that so far needed only built-in tools may be running fine behind the `ant` CLI worker. Attaching memory changes the requirement: in Claude Managed Agents (beta), the CLI worker supplies its fixed tool set but leaves `memory_store` resources unmounted. Moving to the C#, Java, PHP, Ruby or Rust SDK does not help, because the support is absent there too. The component that brings memory stores into a `self_hosted` sandbox is `EnvironmentWorker`, available in Python, TypeScript and Go.